Nadia runs a small bike rental business and codes on the side. Her booking helper is defined with the OpenAI Agents SDK as `Agent(instructions=..., tools=[check_bikes], model=...)`. She wants to try Claude and needs to know where those three settings go.

The Claude Agent SDK for Python holds them in `ClaudeAgentOptions`, which carries the model, tools and system prompt. `instructions=...` becomes `system_prompt=...`, `model=...` stays `model=...`, and `tools=[fn]` splits into `mcp_servers={...}` plus `allowed_tools=[...]`.

```python
from claude_agent_sdk import ClaudeAgentOptions, create_sdk_mcp_server, tool

@tool("check_bikes", "Count available bikes of a size.", {"size": str})
async def check_bikes(args):
    return {"content": [{"type": "text", "text": "3"}]}

options = ClaudeAgentOptions(
    model="claude-sonnet-5-5",
    system_prompt="You help customers book bikes.",
    mcp_servers={"shop": create_sdk_mcp_server(name="shop", tools=[check_bikes])},
    allowed_tools=["mcp__shop__check_bikes"],
    setting_sources=[],
    permission_mode="default",
)
```

The last two lines matter: since claude-agent-sdk 0.2, leaving them unset loads the user and project Claude Code settings and lets the CLI choose the permission mode.